**I created agents on my self-hosted server but the Claude Console shows nothing**

*The create calls succeeded, and I can run sessions. When I log in to the Claude Console, though, none of these agents are listed. Is there a sync delay?*

Waiting won't help, because resources on a self-hosted Claude Managed Agents server don't appear in the Claude Console. Your server keeps its own database, separate from the hosted service.

To view the resources that you created there, open the console on your own server. The separation applies in the other direction too: a self-hosted server starts empty and can't import what you built on the hosted service, so those hosted resources need to be created again on your server.